# Cmd+S and Cmd+R in the iOS Simulator pane

**Cmd+S** saves a screenshot and **Cmd+R** saves a screen recording in the iOS Simulator pane of Claude Code Desktop, the pane that shows your app running in Apple's iOS Simulator next to the conversation. The pane's capture buttons do the same jobs as the two shortcuts. Either way, the files are saved to your Desktop. The pane is in public beta on macOS.